Oskar supports surveyors who use a mapping application. In their program, turning the mouse wheel while holding Ctrl does something different from turning it alone, and it matters which part of the map sits under the pointer. He needs to represent both details in one action.

In the Claude beta Messages API, the computer toolset's scroll input, `BetaComputerScrollInput`, has two optional fields for this, and each may also be null. `coordinate` is an array of exactly two numbers: x pixels from the left edge and y pixels from the top edge. `text` is a key combination to hold down during the scroll, such as "ctrl", "shift" or "ctrl+shift".

```json
{
  "scroll_direction": "up",
  "scroll_amount": 2,
  "coordinate": [640, 360],
  "text": "ctrl"
}
```

The other two fields, `scroll_direction` and `scroll_amount`, are required. Without `coordinate`, the scroll happens at the current cursor position.